**Test users only** is the **Who can link** option that opens an organization-only Sign in with Claude OAuth app (beta) when Anthropic hasn't approved it yet. Before saving that choice, add up to 10 members under **Test users**, and afterward publish the app. If Anthropic has approved the app, the available option is **Any Claude user**, which requires the homepage to be on a proven domain. Opening the app can stop organization members from signing in until approval.